You do not have to write the poll, dispatch and tool-execute loop yourself when serving a self-hosted Claude Managed Agents environment (`config.type: "self_hosted"`). One option is the CLI command `ant beta:worker poll`. The primary path is in the Anthropic SDK, where a single class wraps that loop and offers a `.run()` method that continues until it is cancelled. That class is `EnvironmentWorker`.